# Troubleshooting: a Claude agent shows nothing between tool calls

**Symptom.** An app on the Claude Messages API runs many tool calls in a row with a blank screen. Sometimes this begins after a model switch: notes that used to appear as text between calls have vanished.

**Likely cause.** On models that write progress updates, such as Claude Opus 5.5, those notes can come back as thinking blocks. A progress update is a short note on what Claude found and what comes next. Its block is empty by default, so code that renders only `text` blocks has nothing to display.

**Checks, in order.**

1. *Is the display value set?* `thinking.display` must be `"updates"`, for example `thinking={"type": "adaptive", "display": "updates"}` in the Python SDK. This fills the updates and keeps reasoning blocks blank.
2. *Is the beta on this request?* The setting is in beta. Every request needs `thinking-display-updates-2026-08-18`, including later turns of the loop.
3. *Does the renderer read thinking blocks?* It has to show any thinking block with text in it.
4. *Is the model supported?* The list is `claude-fable-5-2`, `claude-mythos-5-2`, `claude-fable-5-1`, `claude-mythos-5-1`, `claude-fable-5`, `claude-opus-5-6`, `claude-opus-5-5`, `claude-sonnet-5-6` and `claude-sonnet-5-5`.

**If some steps are still quiet.** That can be normal. On these models Claude may go straight to a tool call with no update, or leave a brief comment as a text block. Keep rendering text blocks alongside the updates, and let the interface tolerate a step that has no note.